# Troubleshooting programmatic tool calling: where each failure shows up

Programmatic tool calling on the Claude API lets Claude's code call your tools inside a code execution container (tool version `code_execution_20260120` or later). Failures surface in different places, so start by finding where the message appeared. The `allowed_callers` field mentioned below lists who may call a tool: `"direct"` for Claude itself, or a code execution version for its code.

**HTTP 400 `invalid_request_error` concerning `tool_choice`.** The request's `tool_choice` names a tool that lacks `"direct"` in `allowed_callers`. `tool_choice` has no way to force a programmatic call to a particular tool. Either add `"direct"` to that tool's `allowed_callers`, or take the tool out of `tool_choice` and let Claude call it from code.

**HTTP 400 `invalid_request_error` containing `Circular $ref detected`.** A custom tool's `input_schema` has a reference cycle, for example a schema referring to itself, and its `allowed_callers` includes a code execution version. Such a tool cannot be enabled for programmatic calling, although direct tool calling accepts the identical schema.

**`error_code` of `invalid_tool_input`.** This value is found in the response, on the `code_execution_tool_result` error block. It means the code execution tool was given invalid parameters.

**`TimeoutError` in `stderr`.** Your tool result did not arrive within about 4 minutes, so the pending call raised an exception inside the running code:

```json
{
  "type": "code_execution_tool_result",
  "tool_use_id": "srvtoolu_abc123",
  "content": {
    "type": "code_execution_result",
    "stdout": "",
    "stderr": "TimeoutError: Calling tool ['query_database'] timed out (no response after 270s).",
    "return_code": 0,
    "content": []
  }
}
```

The `return_code` in this example is 0, so read `stderr` to detect the timeout. A supporting model such as `claude-opus-5-6` receives the error there and typically retries the call.